"Where do I get the right credential?" asked Wen, a research computing administrator at a university. She had learned that managing machine identities in her lab's Claude workspace needed a special token, and the key she already held was the wrong kind.

The Claude API's Service Account Workspace Member endpoints, part of the beta organization API, require an OAuth access token with the `org:admin` scope. Wen has two ways to obtain one. The first is to log in from the command line and request that scope:

```
ant auth login --scope org:admin
```

The second is a workload identity federation (WIF) rule, which Anthropic's documentation covers in "Manage WIF with the Admin API." Either route yields a token accepted under `/v1/organizations/workspaces/{workspace_id}/service_accounts`. Her Admin API key cannot substitute for that token, since these endpoints do not accept Admin API keys.